Claude Code is Anthropic's product for building software with Claude. Its scope runs across four kinds of work: planning a change, writing the code, debugging it, and shipping the result. The product is meant to be used wherever a developer codes, so it is not tied to one fixed place of work. Someone asking which Anthropic product covers software development from plan to release is asking about Claude Code.